An error-free run history doesn't rule out a problem when a scheduled deployment has stopped starting sessions on a self-hosted Claude Managed Agents server. Ask first whether your servers were down or busy, since either condition delays runs or skips them. Then look at how the server authorizes requests. If it relies on your own authorization service, that explains the silence, because such a server doesn't run schedules.